Each document that Claude builds with a Skill involves both an API call and a file download. The Claude Cookbook's financial Skills notebook (Python) folds the two steps into one function so that every workbook or deck needs a single call. The function ends by passing its `prefix` argument, such as `"portfolio_analysis_"`, to the notebook's `download_all_files` utility and returning the API response together with the download results. That function, the notebook's own helper, is named `create_skills_message`, and its last lines are:

```python
results = download_all_files(client, response, output_dir=str(OUTPUT_DIR), prefix=prefix)
return response, results
```